**The `holdings-sanity` subagent**

`holdings-sanity` is a subagent in Anthropic's Claude for Financial Advisors plugin that checks holdings data ahead of drift analysis in the portfolio-rebalance-review skill. Its output is a flag table plus an explicit list of checks that passed. The table's `Contaminates` column names the downstream figure each problem feeds. A verdict of `BLOCKING` indicates a flag that would corrupt the drift table itself, which Claude must resolve with the advisor first. A verdict of `FLAGS` lets the review go on, with the caveats carried into the output. The subagent never repairs data, drops a position or estimates a missing field.